A firm's innovation lead likes one of Anthropic's ready-made packages for Claude, but its review positions are not the firm's, and partners want a sign-off step added. She does not need to start from nothing. Plugins bundle skills, subagents and connectors into a single installable package for a practice area, and the ones that Anthropic builds are open source. A firm can install them as shipped, or fork them, meaning copy and modify them, to swap in its own playbooks and add approval workflows. Forking covers both of her changes. Partner plugins are a second kind: Anthropic's legal industry guide describes them as bringing specialized data and provider-built skills into Claude.